**Decision guide: usage credits or an upgrade for a Claude Pro subscriber who wants Fable**

The promotion that let subscribers put up to 50% of their weekly limit toward Claude Fable 5 at no extra cost ended on July 19, 2026 at 11:59:59 PM PT. It never covered Claude Fable 5.2 or Fable 5.1. People on the Pro plan or a standard Team seat now have two ways to keep using Fable 5.

**Option 1: stay on the plan and use usage credits.** Usage credits are pay-as-you-go payments for usage beyond what the plan includes, and on these plans Fable models run on them from the start.

**Option 2: upgrade to Max or Ultra.** Fable models are then included, up to 50% of the weekly usage limits. Two details affect whether the upgrade meets your need:

- *The 50% is not a bonus.* Fable models and other Claude models draw from the same limits, and you can never use more than your weekly limit. Your usage settings track both kinds of usage.
- *Reaching the Fable limit brings another choice.* You can continue on Fable models with usage credits, or switch to another Claude model to remain within the plan's usage limits. Someone who needs Fable for more than half of a weekly limit will still pay with credits for the excess.

These two details also apply to premium seats on Team plans and premium seats on seat-based Enterprise plans.

**Check the launch offers before deciding.** Subscribers on eligible paid plans get extra Fable usage for a limited time after the Fable 5.2 launch, so usage during that period may not reflect what the plan normally includes.